**Printing evaluation results with json.dumps**

`json.dumps(results, indent=2)` formats the results of the Python evaluation pipeline from the Claude Academy course "Claude with Amazon Bedrock" as indented JSON. Here `results` is the list returned by `run_eval`, the function that runs the whole dataset. The printout is an array of objects, one for each test case execution. Every object contains Claude's output, the original test case definition and the score.

```python
print(json.dumps(results, indent=2))
```